After a migration from Claude Fable 5.1, history edits that may have gone through without an error become certain failures. On Claude Fable 5.1 an edit ahead of a thinking block might or might not return a 400; on Claude Fable 5.2 and Claude Mythos 5.2 it does, regardless of account. Only `prefix_mismatch_behavior` set to `"drop_block"` avoids the rejection. An unset field is no longer a way to merely log `thinking_mismatch_allowed` entries, because these two models enforce the Claude API's prefix check universally.